**`output_tokens` differed between the two calls in our Claude API cache probe, yet the script exited cleanly. Bug?**

That is correct behavior. A cache probe tests prompt caching by sending one byte-identical request twice, and it prints four usage meters for both requests: `input_tokens`, `cache_creation_input_tokens`, `cache_read_input_tokens` and `output_tokens`. Only one of them drives the failure exit, and only on one request. The script exits non-zero if `cache_read_input_tokens` on the second request is zero.

A difference in `output_tokens` therefore doesn't fail the probe, and neither does any value on the first request. Your clean exit means that the second request read at least some input from the cache. The remaining printed meters are there for you to inspect. Rerun sparingly, since every run spends real tokens and may execute your tools.